What is retained when a request to Claude includes a JSON schema for the output, or a tool with `strict: true`? Only the schema itself, held in a cache for at most 24 hours since it was last used. The prompt is not stored, and neither is what Claude writes back. Structured outputs are listed with zero data retention (ZDR) eligibility of "qualified", and Covered Models are subject to restrictions.